New local Code sessions in Claude Desktop began handling worktree failures differently in v18.19841.1 (2026-12-01). If the worktree's folder couldn't be set up, a session that the user started usually opened in the project folder instead of stopping, and a notice said so. Claude then edited the user's files directly, on the folder's current branch. The Worktree location can be changed in Settings.